**Keeping the starting model fixed across Claude Code upgrades**

An organization may want every new Claude Code session to begin on the same model regardless of which release developers have installed. Left alone, that starting model follows the choice built into each version, so an upgrade can move it. On Claude Code v2.1.236 or later, an administrator holds it in place with the `ANTHROPIC_DEFAULT_MODEL` variable. What aliases such as `opus` and `sonnet` resolve to is handled by separate variables.